**Q: Our team handles matters in both the U.S. and Germany. I assume the CoCounsel Legal plugin for Claude can research German law as well as American law?**

No, it is limited to American law. The CoCounsel Legal plugin, part of Anthropic's claude-for-legal GitHub repository, runs jurisdiction-specific legal research across U.S. federal and state law, and its README lists foreign or non-U.S. law among the things it should not be used for. A German-law question therefore falls outside its scope. For the U.S. side of your matters, the plugin uses Westlaw Deep Research to return fully cited reports, and the citations link to Westlaw and Practical Law sources.